Machinists keep emailing Tomasz photos of brackets and asking for 3D models. He wants a web app in which a user drags and drops an image of a metal part and gets back a STEP file, an industry standard for 3D models. He is unsure how much freedom to give Claude.

This app is a perfect candidate for a workflow built with the Claude API, meaning a series of calls to Claude through predetermined steps. Tomasz has a good idea of exactly what to do once an image arrives, and he can easily write it in code as a predefined series of steps: have Claude describe the object, have Claude model it with the CadQuery library, create a rendering, and have Claude grade the rendering against the original image. An agent is for cases where the task or its parameters are uncertain.